The unified HIPAA configuration on Claude Enterprise plans does not delete local work when an organization moves to it from the earlier HIPAA configuration for Claude Code (local mode) and Cowork (local mode). The move doesn't halt cleanup either. Developers' computers continue the cleanup they already run, which can permanently delete work idle for 30 days or for the cleanup period that's set.